**Web search or web fetch: aren't they the same thing?**

*Both seem to give Claude internet access through the Claude API. Does it matter which one I pick?*

It matters, because the two Claude Platform tools serve different needs. Web search is for searching the web and citing the results. Web fetch is for reading content from specific URLs, bringing that live content into Claude's context.

Take two requests. "Find recent quantum computing breakthroughs and cite them" calls for web search. "Read the page at this URL and summarize it" calls for web fetch.

Both are server tools, which the API runs for you. Their basic versions are `web_search_20250305` and `web_fetch_20250910`. Domain filters also differ: web search supports subpaths such as `example.com/blog`, while web fetch matches on the domain only.